**Q: For an MCP app widget, I assume I call `app.connect()` first and attach my handlers once it resolves. Correct?**

No, the order is the reverse. The `build-mcp-app` skill in the `mcp-server-dev` plugin says to set handlers BEFORE connecting. A widget, the UI that an MCP app renders in an iframe in the chat, starts up in three steps: construct the `App` from `@modelcontextprotocol/ext-apps` with a name and version, assign handlers such as `app.ontoolresult`, and only then await the connection.

```js
const app = new App({ name: "ContactPicker", version: "1.0.0" }, {});

app.ontoolresult = ({ content }) => {
  const contacts = JSON.parse(content[0].text);
  render(contacts);
};

await app.connect();
```

In this example from the skill, the handler receives `{ content }` and reads the tool's JSON data from `content[0].text`.